The owner of a plumbing business wants customers to get a text message from the support line, and his nephew, who is writing the integration, needs to know which permission to request. The business uses Zoom Contact Center.

The Zoom plugin, a partner-built Claude plugin in Anthropic's knowledge-work-plugins repository, has a granular OAuth scopes reference that maps endpoints to scopes, the named permissions an app asks for. According to that reference, the Contact Center SMS group has one endpoint, Send an SMS, and its scope is:

```
contact_center:write:sms:admin
```

The action is `write` and the resource is `sms`. A similar-sounding endpoint in the Messaging group, Send a message, uses a different scope, `contact_center:write:messaging:admin`, so the nephew matches the endpoint name before copying.